**I'm building a slim container image for a self-hosted Managed Agents worker. Bash is somewhere on `PATH`, so that should be enough, right?**

No. The SDK helpers for self-hosted sandbox workers need `/bin/bash` at that exact path, and they do not look it up through `PATH`. Make sure the image has bash there.

The remaining dependencies vary by SDK language:

- **TypeScript** additionally requires Node.js 22+, along with `unzip` and `tar`. Those two tools are expected on `PATH`.
- **Python and Go** extract archives with their standard libraries, so the `unzip` and `tar` requirement applies only to TypeScript.

An image for a TypeScript `EnvironmentWorker` therefore needs `/bin/bash`, `unzip`, `tar` and Node.js 22 or later.